**Enabling runs on an agent after its session was created**

You create a session while the agent has dynamic workflows off, then update the agent to turn them on. The session you already have is unaffected, whereas a session created after the update gets the new value. Claude Managed Agents, a beta feature, behaves this way because each session copies the agent's `workflows` setting at creation. The setting is part of the `multiagent_20261001` type, unavailable on Amazon Bedrock.